**Q: Someone told me a Claude skill's YAML header only needs a name and a description to get started. Is that true?**

It is. The header is called the YAML frontmatter, and Anthropic's "The Complete Guide to Building Skills for Claude" calls it the most important part of a skill, because it is how Claude decides whether to load the skill. The minimal version sits between `---` lines and has two required fields, `name` and `description`:

```yaml
---
name: your-skill-name
description: What it does. Use when user asks to [specific phrases].
---
```

The `name` must be kebab-case, with no spaces or capitals, and it should match the skill's folder name.